**Organization rollout of the Claude Code GitHub Action**

Organization rollout extends the Claude Code GitHub Action beyond what quick setup (`/install-github-app`) and manual setup cover, since both configure one repository at a time. It has three parts:

* Install the Claude GitHub App once at the organization level, for all repositories or a selected list.
* Store the authentication secret as an organization-level Actions secret, so that repositories don't each need a copy.
* Add the workflow file to every repository that should run the action, or define the job once as a reusable workflow that each repository calls.